**My plugins live on my laptop, so an API key inside one never reaches the server I SSH into from Claude Desktop. Correct?**

That's mistaken. For SSH sessions, which run Claude Code on a remote machine, Claude Desktop copies most of your enabled user-scope plugins to `~/.claude/remote/plugins/` on that machine. Most of the plugins and skills enabled on your Claude account go to the same folder.

Desktop doesn't redact the copies. Any secret in those files travels with them, and that includes a secret in a plugin's `.mcp.json` file. An API key written into one of the copied plugins therefore ends up on the remote machine, so check what your enabled plugins and skills contain before connecting.